**Test plan: confirming that a Go service sets file expiry as intended**

*Scope.* The service uploads PDFs to the Claude Files API with the Claude API Go SDK. Drafts should expire after a day, and final versions should have no expiry. The plan checks both paths through `ExpiresAt`, the metadata field that reports when a file expires.

*Precondition.* All calls use `client.Files` on SDK 1.65.0 or later and carry no beta header. A request that sends the old header `files-api-2025-04-14` gets the expiry time back only when one was set, so search the service for that string and remove it before testing code that reads `ExpiresAt`.

*Case 1: a draft.* Upload with a lifetime of 86,400 seconds, passing the integer through `anthropic.Int`.

```go
report, err := os.Open("report.pdf")
if err != nil {
    log.Fatal(err)
}
defer report.Close()

temporary, err := client.Files.Upload(ctx, anthropic.FileUploadParams{
    File:             anthropic.File(report, "report.pdf", "application/pdf"),
    ExpiresInSeconds: anthropic.Int(86400),
})
if err != nil {
    log.Fatal(err)
}
fmt.Println(temporary.ID, temporary.ExpiresAt)
```

Expected result: the output shows the file's ID followed by a time one day after the upload.

*Case 2: a final version.* Run the same upload with the `ExpiresInSeconds` line removed. Expected result: `ExpiresAt` is the zero `time.Time`, which is how the Go SDK represents a file without an expiry, and `ExpiresAt.IsZero()` returns true.

*If Case 1 shows the wrong time.* Fix the number and upload again, because an expiry can't be changed on an existing file.

*Outside this plan.* Neither case says anything about removal of the draft's data, as expiry is not a guaranteed-deletion control.